The choice to accept lower-confidence sources in a SaaS contract review belongs to a lawyer. If Westlaw or the firm's research platform turns up little or nothing on a statutory override that might affect the deal (a consumer-protection rule, auto-renewal statute or data-portability mandate, for example), Claude's instructions are to state the results and halt. Web search and model knowledge may not be used to patch the gap without asking first. Anthropic's claude-for-legal repository calls this the "No silent supplement" rule, part of the saas-msa-review skill.